The old server chart of self-hosted Claude Managed Agents carries a memory limit of 4 GiB. Under that limit, a session that has a thread larger than 512 MiB ends permanently. A Kubernetes redeploy avoids this by first editing the old server values file: set `server.resources.limits.memory` to the limit that the deployment runs with now. Unless someone changed it, that value is `6Gi`.